A game studio's backend team already operates Redis, and its lead, Amara, would like the conversations of their quest-writing agent saved there without adding another service. The Claude Agent SDK for TypeScript offers a reference adapter for this, `RedisSessionStore`, backed by the `ioredis` client. She copies it from `examples/session-stores/redis`, because it's reference code that is neither published to npm nor maintained for production. It takes a `client` and a key `prefix`, and the instance is handed to `query()` as `sessionStore`:

```typescript
import Redis from 'ioredis'
import { query } from '@anthropic-ai/claude-agent-sdk'
import { RedisSessionStore } from './RedisSessionStore.js'

const store = new RedisSessionStore({
  client: new Redis({ host: 'localhost', port: 6379 }),
  prefix: 'transcripts',
})

for await (const message of query({
  prompt: 'Hello!',
  options: { sessionStore: store },
})) {
  // ...
}
```

Redis eviction will silently drop session data, so Amara sets `maxmemory-policy noeviction` or uses a dedicated DB.